# Reading a compaction-enabled `chat()` line by line (Claude TypeScript SDK)

Compaction is a Claude API beta for Fable / Mythos 5/5.1/5.2, Opus 4.6+ and Sonnet 4.6+ that summarizes older context server-side. The numbered comments in this function match the notes below it.

```typescript
import Anthropic from "@anthropic-ai/sdk";

const client = new Anthropic();
const messages: Anthropic.Beta.BetaMessageParam[] = []; // 1

async function chat(userMessage: string): Promise<string> {
  messages.push({ role: "user", content: userMessage });

  const response = await client.beta.messages.create({
    betas: ["compact-2026-01-12"], // 2
    model: "claude-opus-5-6",
    max_tokens: 16000,
    messages,
    context_management: {
      edits: [{ type: "compact_20260112" }], // 2
    },
  });

  messages.push({ role: "assistant", content: response.content }); // 3

  const textBlock = response.content.find(
    (b): b is Anthropic.Beta.BetaTextBlock => b.type === "text", // 4
  );
  return textBlock?.text ?? ""; // 5
}
```

1. The history lives outside the function, so it survives between calls, and its type comes from the SDK. Hand-written interfaces for API data are unnecessary and should be avoided, because the SDK already supplies types such as `Anthropic.MessageParam`, `Anthropic.Message` and `Anthropic.Tool`. This beta call uses `Anthropic.Beta.BetaMessageParam`.
2. Two identifiers switch the feature on, and they are spelled differently. The beta flag has hyphens, `compact-2026-01-12`. The edit type has one underscore and an unbroken date, `compact_20260112`.
3. The entire content array is stored. When the server compacts, it returns a `compaction` block that has to travel with later requests. Pushing only the reply string here would lose that block.
4. The type guard narrows the result of `find` to a text block, which lets TypeScript accept the access to `.text`.
5. The caller receives the reply text, or an empty string when the response holds no text block. What is returned and what is stored are deliberately different values.